**Running a bundled script from a plugin hook**

Suppose a Claude Code plugin includes `scripts/process.sh` and should execute it on the `PostToolUse` event. The hook's `command` needs the plugin's install location, and that location has to survive as one word even when it contains spaces. A shell-form hook meets both needs by starting the command with the root variable in double quotes, followed by the script's relative path. The variable is `${CLAUDE_PLUGIN_ROOT}`:

```json
{"hooks": {"PostToolUse": [{"hooks": [{"type": "command", "command": "\"${CLAUDE_PLUGIN_ROOT}\"/scripts/process.sh"}]}]}}
```